# Recipe: repeat one parallel tool use probe across Claude models

A team choosing among Claude models can send each the same probe with the Python SDK and record how many `tool_use` blocks (tool requests) come back in one response.

**Probe.** Define `get_weather` (required string `location`) and `get_time` (required string `timezone`, for example America/New_York) in `tools`. Ask, "What's the weather in SF and NYC, and what time is it there?" The question needs several independent lookups, which suits a test for parallel calls.

**Steps.**

1. Set `ANTHROPIC_API_KEY` and create `client = Anthropic()`.
2. Send the baseline request:

```python
response = client.messages.create(
    model="claude-opus-5-6", max_tokens=1024, messages=messages, tools=tools
)
```

3. Build one `tool_result` per call, using simulated values such as "2:30 PM PST".
4. Add `response.content` to `messages` as the assistant turn, followed by one user message with all results.
5. Make the same `create` call again for the final answer.
6. Reset `messages`, change `model`, and repeat.

**Candidates that support parallel tool use.**

| Family | 5.x and preview | 4.x |
|---|---|---|
| Opus | `claude-opus-5-6`, `claude-opus-5-5`, `claude-opus-5` | `claude-opus-4-8`, `claude-opus-4-7`, `claude-opus-4-6`, `claude-opus-4-5-20251101` |
| Sonnet | `claude-sonnet-5-6`, `claude-sonnet-5-5`, `claude-sonnet-5` | `claude-sonnet-4-6` |
| Haiku | `claude-haiku-5-5` | `claude-haiku-4-5-20251001` |
| Fable | `claude-fable-5-2`, `claude-fable-5-1`, `claude-fable-5` | none |
| Mythos | `claude-mythos-5-2`, `claude-mythos-5-1`, `claude-mythos-5`, `claude-mythos-preview` | none |

Support means that a model may request multiple tools in one response. Record the count for each run instead of assuming a fixed number.